Some choices that a company makes while preparing to give its customers Enterprise Frontier Safeguards (EFS) can't be taken back, which is why the Claude Platform procedure has a fixed order. Terms come first, followed by an access check, then the bucket connection, and finally the workspaces for customers' traffic. A company goes through this organization setup for offering EFS a single time.